**Cluster flags are on, managed identity exists, service account exists. What ties the identity to the service account so my AKS pod can get Entra tokens for Claude?**

A federated credential does. It lives on the user-assigned managed identity and trusts your Azure Kubernetes Service (AKS) cluster's OIDC issuer for one specific service account. Read the issuer URL, then create the credential:

```bash
AKS_OIDC_ISSUER=$(az aks show \
  --resource-group <RESOURCE_GROUP> \
  --name <CLUSTER_NAME> \
  --query oidcIssuerProfile.issuerUrl -o tsv)

az identity federated-credential create \
  --resource-group <RESOURCE_GROUP> \
  --identity-name claude-inference-identity \
  --name claude-inference-aks \
  --issuer "$AKS_OIDC_ISSUER" \
  --subject system:serviceaccount:inference:claude-inference \
  --audience api://AzureADTokenExchange
```

Here the subject names the `claude-inference` service account in the `inference` namespace. The audience is Microsoft Entra's fixed value for incoming Kubernetes tokens. With this link in place, the pod can redeem its projected token for the Entra token used in Workload Identity Federation with the Claude API.